With ten minutes left before a demo, a solutions consultant named Rafael wants to know whether the customer support feature in his Android build is basically alive. A full test pass is out of reach. The Zoom plugin's Contact Center Android runbook, in Anthropic's knowledge-work-plugins repository, lists three quick probes for a Zoom Contact Center integration, meant to be run before deep debugging.

First, Rafael checks that the engagement context and status APIs return valid values. Second, he confirms that the start/end flow works once end-to-end for the target channel. Third, he watches that listener callbacks fire on switch and end events without stale state. In the runbook's order, these probes come after the cleanup and upgrade checks and just before the fast decision tree, which maps symptoms to likely causes.